**How to record gaps on the claude-for-manufacturing intake form**

The intake form contract in the claude-for-manufacturing plugin (anthropics/claude-plugins-official) specifies what to write when a customer's RFQ (request for quotation) leaves something out or contradicts itself.

**Start by telling absence from conflict.** A field that was never stated belongs in the `missing_register` and needs a question to the customer. A field given different values in two places belongs in the `ambiguous_register` and needs a decision. Keep the registers apart, since combining them erases that difference.

**When a commercial term is absent,** set it to null, never to an empty string, and add it to the missing register. This applies to `payment`, `freight`, `packaging` and `liability`, which are recorded as stated for the whole inquiry so they survive from intake to quote. If a stated term clashes with the plant's standard, flag it instead of accepting it silently.

**When material is absent,** leave the line's `material` null. The `quote-build` skill blocks that line, quotes the others and lists the blocked one.

**When geometry is absent,** still supply `geometry_inputs`, the required list of files or statements that could describe the part's shape. An empty list states that the package carries no geometry at all. The line's `geometry_path` is then `none`, as with a repeat part named by number only, and it is priced from its routing after Gate 3 or raised as a question to the customer.

**When only written specifications exist,** list them in `geometry_inputs` with type `text_spec`, along with `name`, `revision` and `source_ref`. With no drawing, the path is `A`: the part is built from the text, every dimension is `from_text`, and any price is a ROM (rough order of magnitude) rather than a firm quote.